**Q: I'd like to show users a "prompt size" meter before they hit send. Can I ask Claude to count tokens from my SwiftUI app using the Foundation Models integration?**

No. Token counting is one of the Claude API features that Claude for Foundation Models, the beta Swift package, does not provide, because Apple's Foundation Models provider protocol has no representation for it. You learn about oversized requests from errors instead. A request over the API's size limit (HTTP 413), or an invalid request whose message contains the word `context`, arrives as `LanguageModelError.contextSizeExceeded`. The usual prompt-too-long error arrives as a non-public error type, so add a general `catch` and read `localizedDescription` to see the API's message.